Claude Haiku 5.5, Claude Sonnet 5, Claude Sonnet 5.5, Claude Sonnet 5.6, Claude Opus 4.8, Claude Opus 5, and Claude Opus 5.5 form a seven-model list with no Claude Fable or Claude Mythos entry and no Claude Opus 5.6. A developer adding `browser_toolset_20260801` to a Messages API request, so that Claude can drive the application's own browser with the browser use tool, chooses from this list when the deployment is Microsoft Foundry (hosted on Azure).